`ant auth login` is the sign-in command of Anthropic's `ant` CLI for Claude Platform.

```bash
ant auth login
```

Running it opens your browser. The first time you sign in, you select an organization if you belong to more than one, and after that you select a workspace. This CLI sign-in is recommended for local development with Claude Managed Agents, which is in beta.